Kenji, a computing student on an internship at a food delivery startup, has obtained a Zoom chat service in the Android app and is unsure what to call on it next. He wants the short list of calls that run a service through its life.

The Zoom plugin, found in the `partner-built` folder of the GitHub repository anthropics/knowledge-work-plugins, includes an Android reference map for the Zoom Contact Center Android SDK. It lists four service lifecycle methods:

```
init(item)
login()
logoff()
fetchUI()
```

Only `init(item)` is shown with an argument. The map keeps this group apart from the service factory methods, such as `getZoomCCChatService()`, and from the SDK-level call `ZoomCCInterface.init(...)`. Ending a conversation is also a different group: `endChat()` and `endVideo()` are listed as engagement control. For exact signatures, Kenji opens the map's primary reference, https://marketplacefront.zoom.us/sdk/contact/android/index.html.